**Q: What should I do with a column I have no data for, like `Method ID`, in a TRES bulk transaction upload?**

Keep it in the header row. According to the `tres-upload-tx-header-validation` skill in the TRES Finance plugin for Claude Code, all 16 columns other than `Fiat Value` are required in the header row even when a given cell is empty. Those 16 are `Year`, `Month`, `Day`, `Time`, `Organizational Wallet`, `Participating Wallet`, `Network`, `Direction`, `Financial Action`, `Asset Identifier`, `Amount`, `Fiat Currency`, `Transaction Hash`, `Transfer ID`, `Function Name` and `Method ID`. `Fiat Value` is the one optional column, and the skill says to include it in the header too so that the template stays aligned.